"Unconfirmed" is the availability status for a Claude feature that has not been verified either way on a platform. It applies to token counting for Claude Fable 5.2 and Claude Mythos 5.2 on Amazon Bedrock. The status is narrower than it may look next to Bedrock's general listing, where token counting is GA: the GA mark describes the platform overall, and for these two models support has been neither shown nor ruled out.